`kubectl exec` is how you check JWT-SVID claims on Kubernetes: run the decoding command inside the application container, so that you see what Idira Secure Workload Access issues to that workload. On VMs and bare metal, the equivalent is running the command as the workload's user. A JWT-SVID is the identity token exchanged for Claude API access through Workload Identity Federation. Because it is a live credential, never paste it into a web-based decoder.